After closing her ice cream stand for the winter, Mei paused her ads. With warm weather back, she assumes turning them on again will bring the same results the next morning.

The Change Playbook, a reference file of the ad-manager skill in Anthropic's small-business plugin, says restarting is not free. A restarted campaign re-enters the ad platform's learning period and performs worse for several days. The playbook's instruction to Claude is two words: "Say so."

For Mei, that means hearing about the weaker first days when the restart is proposed. A restart spends her money, so it also goes through the playbook's approval block, a short summary of the change, its monthly cost today and after, the expected effect on results and whether it can be reversed. The block ends with "Proceed?", and the restart waits for her yes.